Before a wedding photographer lets anyone see her new portfolio site, she wants to look at it herself. Layout matters in her trade, and she dislikes the idea of describing a design, waiting, and finding that something half-finished is already public.

With the Floot plugin for Claude, seeing the app and releasing it are separate steps. Floot's Claude marketplace listing says: "A live preview updates while Claude works, and you publish when it looks right." The live preview is a view of the app that changes as Claude writes the code in the Floot project, so she can watch the gallery take shape during the work. The timing of publication is hers: by the listing's account, she publishes once she judges that the site looks the way she wants.